# `platformOverrides` in Claude Desktop `managedMcpServers` entries

`platformOverrides` became available on local, remote and web search entries of the managed key `managedMcpServers` in Claude Desktop v4.29.0 (2026-10-27). It gives an MCP server entry a different command, arguments, environment or helper on Windows, macOS or Linux. Any setting that the override leaves out keeps the entry's own value. A mistake under any one operating system drops the server on every device, and releases before v4.29.0 use the entry's own settings on every device.